An application built on the Zoom Video SDK for Windows initializes the SDK a single time and registers a delegate so that it receives event callbacks. Both jobs are done on one shared object, the SDK's singleton entry point. Initialization goes through `initialize(params)`, which reports its result as `ZoomVideoSDKErrors`, and callback registration goes through `addListener(delegate)`, which returns nothing (`void`). According to the Zoom plugin's Windows API reference, the object carrying these methods is the `IZoomVideoSDK*` obtained from `CreateZoomVideoSDKObj()`.

```
CreateZoomVideoSDKObj() → IZoomVideoSDK*
initialize(params)      → ZoomVideoSDKErrors
addListener(delegate)   → void
```